Access to self-hosted Claude Managed Agents, the form of Managed Agents in which the API is served from your own server, is granted on request. The request goes to your Anthropic account team. People whose Claude Console organization already has access take a different route: they sign in to the Claude Console at https://platform.claude.com and switch to the organization that holds the access.